Cost, latency, tool-call count and output length are four side-channel metrics, meaning per-case measurements other than output quality, that the runner of a Claude app eval can log. The runner is the script or harness that executes the app against each input. Output length may be counted in words or in tokens. These values sit alongside the quality grade for the case and do not replace it.